Planning to let scripts or Terraform run Claude Tag through the beta Claude Tag API, available only to Claude Enterprise organizations, means preparing for a pair of gaps. Certain changes, like disconnecting a Slack workspace, are refused for people yet have no endpoint, and they require an owner to disable the restriction. Separately, permitted edits to Claude Tag Bundles, which grant access to things such as repositories, can still broaden Claude's access. These are the two limits of Claude Tag read-only mode.